An auditor points at a posting from eight months ago and asks Fatima, a hotel group's accounting manager, what it was for. The memo reads only "adj," and she resolves to set a standard for her team. The journal-entry-prep skill in Anthropic's finance plugin says every journal entry should have seven supporting items:

1. A clear, specific description or memo of what the entry records and why.
2. Calculation support showing how amounts were derived (formula, schedule, source data reference).
3. References to source documents, such as PO numbers, invoice numbers, contract references or the payroll register.
4. The accounting period the entry applies to.
5. Who prepared the entry and when.
6. Evidence of review and approval per the authorization matrix.
7. A reversal indicator showing whether the entry auto-reverses and the reversal date.